**Q: How do the three Commit Commands fit together over the life of a feature?**

The README for Anthropic's Commit Commands Plugin for Claude Code sketches two workflows that cover this. In the feature branch workflow, you run `/commit` repeatedly while building the feature across multiple commits, then run `/commit-push-pr` when ready to create the pull request (PR):

```bash
# Develop feature across multiple commits
/commit  # First commit
# More changes
/commit  # Second commit
# Ready to create PR
/commit-push-pr
```

The maintenance workflow comes later. After several PRs are merged, you run `/clean_gone`, which deletes local branches already removed from the remote and leaves a clean workspace for the next feature:

```bash
# After several PRs are merged
/clean_gone
```